**We're on Slack Enterprise Grid, and listing Claude Tag channels for one of our workspaces gives me a 404. The workspace definitely exists. What's going on?**

A likely cause is that the workspace has not been set up yet. The List Slack Channels endpoint, `GET /v1/organizations/claude_tag/slack_channels` in the Claude API's beta Claude Tag organization API, returns 404 for a workspace that your organization owns only through a Slack Enterprise Grid, and it keeps doing so until that workspace is set up. Ownership through the Grid alone is not enough for the listing to succeed. Also confirm that `slack_workspace_id` holds Slack's identifier for the workspace (for example `T0123ABCD`) rather than the workspace object's `id`.